Anthropic's guide "Building effective AI agents" warns against sending simple tasks to a premium model. Doing so is wasteful, it says, and it is also slower and more expensive at scale. The gap matters more as volume rises: with hundreds or thousands of requests, the differences compound quickly. Since models range from those optimized for the most complex reasoning to those designed for high-volume, straightforward applications, the guide notes that a use case can be matched to the appropriate level of capability.